**Dedicated provider roles for tool output**

OpenAI's API has a role named "tool" for tool results, and Gemini's API has one named "function". To remain compatible with provider APIs built this way, the Model Context Protocol (MCP) forbids a sampling message from combining tool output with text, image or audio content. That prohibition applies to any user message containing blocks of type `tool_result`. Sampling is the mechanism by which MCP servers obtain model generations through clients. Protocol version 2026-07-28 marked it deprecated, so it SHOULD NOT be chosen for new work, and existing code SHOULD switch to integrating with LLM provider APIs directly.